`account_id` and `service_account_id` show which account a Claude Managed Agents (beta) session is reported under when you group the legacy Usage and Cost API's usage report by them. `account_id` identifies the member who started the session, for sessions launched in the Console or with a personal key scoped to a single workspace. `service_account_id` holds an Anthropic-managed service account ID (`svac_...`), for sessions launched with a workspace key or by a deployment. That second kind of usage has `api_key_id` and `account_id` equal to `null`.